**How a Claude Code mod knows which part of the interface it is drawing**

To put its own UI into Claude Code, a mod registers a `ui.render` hook and reads `e.component` to learn which place in the interface is being drawn. Not every place exists in every app; some appear in the Terminal only, others also in the Desktop app or the VS Code extension, so check each one's supported apps. These extension points, one per `e.component` value, are called render sites.